**Token issuer dropdown says v1. Leave it?**

*I'm in the Claude Console's Connect workload wizard, on the Microsoft Entra tile, federating an AKS workload to the Claude API. I assumed the default is the recommended choice.*

The default is right only for some tenants. The **Token issuer** selector starts on v1 to serve tenants whose existing app registrations emit v1.0 tokens. If your Entra tokens are v2.0, switch it to **v2.0 (login.microsoftonline.com)**. To find out which kind you have, decode a sample Entra token and read its `ver` claim. An audience app registration with `api.requestedAccessTokenVersion: 2` yields v2.0 tokens, whose `iss` claim is `https://login.microsoftonline.com/<TENANT_ID>/v2.0`. The choice matters because the issuer URL registered with Anthropic must match `iss` exactly.